On a single host, a podcast network runs the containers that let Claude read its episode-planning MCP server. Scrolling through all the container output, the developer can't tell which lines say that the link to Anthropic was accepted.

For a Claude Enterprise MCP tunnel on Docker Compose, one filter on the tunnel client's log answers this. Run it in the install's deployment directory:

```bash
docker compose logs tunnel-client | grep -E "relay authenticated|at capacity"
```

`relay authenticated` shows that Anthropic accepted the connect token, and those lines should list the route names. No `at capacity` line should appear.

A clean result doesn't prove a current connection or a correct domain and certificate; once the server has a connector, a test tool call is the next step. If the tunnel is a research preview one, the command applies only on release 3.0.0 or later.